**Q: Two things I'm unsure about as a new anthropic-sdk-python contributor: can I give an existing type a second name, and where do errors for the tools get exported?**

The repository's own rules in REVIEW.md cover both, as Important findings.

On renaming, reviewers flag a `TypeAlias`, a plain assignment or an empty `BaseModel` subclass that only renames an existing type. The exception is when it keeps an old public name importable.

On errors, `src/anthropic/tools/__init__.py` exports the shared ones. An error exported from `src/anthropic/tools/browser.py` or `src/anthropic/tools/computer.py` must be specific to that toolset; if it is not, the reviewer reports it.